The head of a security operations center wants to know how her analysts would hear about suspected misuse of Claude, and whether the alerts could reach the tools they already watch. In Anthropic's Enterprise Frontier Safeguards (EFS), automated safety monitoring looks for patterns of misuse across many requests. When it finds a risk, it creates a Safety Case for the customer to review. Her team can read Safety Cases from the company's cloud storage or through an API, and can integrate them with security information and event management systems. One detail affects how analysts work with them: Safety Cases do not include inputs and outputs. Under EFS, inputs and outputs are held in storage that the customer brings and controls.